**Q: I'm the one approving an engineer's proposal to benchmark latency options on our Claude API workload. What should I expect it to contain?**

For a measured latency search on a Claude API workload, the plan states four core items: the levers included, the levers excluded, the budget for measuring and the cost limit per task. A lever is a setting or change that could reduce the wait, and every excluded one gets a line with the reason beside it.

The plan also tells you what will run, in what order, how long it takes, what it costs as a price range, and what you will have at the end. About a screenful is the right length. After approval, the engineer comes back only if the plan outgrows what was approved.